Reminding Claude of the current branch and a deploy freeze on each prompt is a job for a Claude Code hook that runs at prompt submission. The hook exits 0 and prints:

```json
{"hookSpecificOutput": {"hookEventName": "UserPromptSubmit", "additionalContext": "Current branch: release-42. Deploy freeze until Friday."}}
```

Putting the text field outside `hookSpecificOutput`, at the top level, makes Claude Code drop it without any message. The field that carries the text in a `UserPromptSubmit` hook is `additionalContext`.